**Delivering a runner's starting secret without exposing it in arguments**

Encoding doesn't make it acceptable to put a runner's starting secret in command arguments. Claude Code self-hosted runners behind the self-hosted Agent Proxy, which is in public beta, receive the secret as a file, and only the file's path goes on the command line. An on-demand setup has a timing constraint: a `spawn-runner` hook must copy the file in `CLAUDE_RUNNER_WORK_ORDER_FILE` before it exits, because the orchestrator removes that file on exit. The runner learns the path through `--environment-secret-file`.